**Q: Where do I enter the Auto mode classifier model for Claude Desktop on 3P?**

Set `autoModeClassifierModel`, which chooses the built-in safety check's model for tasks and Code sessions, wherever your devices get their configuration:

- **MDM profile or bootstrap server:** add the key to the profile or to the server's response.
- **In-app configuration window:** type the ID into the **Auto mode classifier model** field under **Capabilities**.
- **Enterprise Admin Console:** open **Organization settings**, go to the **Capabilities** page under **Desktop 3P**, fill in **Auto mode classifier model**, and click **Save changes**.

A device on the console's configuration ignores the key from the other sources, so set it in the console for those devices. Once the built-in check ends for all organizations, the key has no effect in Claude Desktop 19.9903.1 or later.